Ten minutes before a film starts, moviegoers ask a cinema chain's chat assistant about swapping seats, and the replies arrive too late to matter. The assistant runs on Claude Opus 5.6 through the Claude API, searches a store of help articles and calls a booking tool. The developer's first instinct is to change models right away.

There is an earlier step. For faster replies from a Claude support chatbot, lower the effort level first and check the response time again.

Changing models comes second. If retrieval-augmented generation (RAG, which here is the help-article search that feeds Claude its context), tool use or long prompts still make replies too slow, try Claude Haiku 5.5. That model is fastest at `low` effort, which suits chat and short tool tasks. Since model choice trades off cost, accuracy and response time, accuracy deserves a recheck after either change.